The Level 1 checks in testing-strategies.md, from the command-development skill in Anthropic's plugin-dev plugin, include three shell commands for a Claude Code slash command file. The first counts `---` markers in the first 20 lines and should return 2, confirming that the YAML frontmatter is both opened and closed. The second verifies the `.md` extension, and the third checks that the file is in the correct location.

```bash
head -n 20 .claude/commands/my-command.md | grep -c "^---" # Should be 2
ls .claude/commands/*.md
test -f .claude/commands/my-command.md && echo "Found" || echo "Missing"
```